**Why older Claude models load all MCP tool definitions upfront on Google Cloud**

A rejected beta header explains why Claude Code loads MCP (Model Context Protocol) tool definitions upfront for some models on Google Cloud's Agent Platform, formerly Vertex AI. The serving stacks for models earlier than Claude Opus 4.5, Sonnet 4.5, and Haiku 4.5 refuse the header that the alternative requires, and `ENABLE_TOOL_SEARCH=true` can't change the outcome for them. With those three models and later ones, Claude Code's default is the alternative, called MCP tool search.